**Q: My reading list is half blog posts and half PDF reports. Do I need to download and attach the PDFs separately, or can one Claude tool cover both?**

The Claude API's web fetch tool covers both, given specific URLs. For a webpage, the API retrieves the full text content. For a PDF, it returns the content as base64-encoded data and processes it like a PDF attached directly to the request, so a separate download step is unnecessary. Websites that are rendered dynamically with JavaScript are currently not supported, so check your blog links for that.

This Python example uses the latest tool version:

```python
import anthropic

client = anthropic.Anthropic()

response = client.messages.create(
    model="claude-opus-5-6",
    max_tokens=4096,
    messages=[
        {
            "role": "user",
            "content": "Summarize the report at https://example.com/report.pdf",
        }
    ],
    tools=[{"type": "web_fetch_20260318", "name": "web_fetch"}],
)
print(response)
```